High-stakes branded content gets a separate validation pass in Tribe AI's Brand Voice plugin for Claude Cowork: it goes to the quality-assurance agent, whose definition is in `agents/quality-assurance.md`. Content that is long-form or complex has its own route, to the content-generation agent described in `agents/content-generation.md`. The instructions to delegate in these two cases come from the plugin's brand-voice-enforcement skill, which applies existing brand guidelines to sales and marketing content.